**Switching extended thinking on or off for a single Claude Code session**

Suppose a settings file has `alwaysThinkingEnabled` at `false` and you want thinking back for one Claude Code session. Any positive number in the environment variable `MAX_THINKING_TOKENS` does that, since the variable outranks the key; adaptive-reasoning models disregard the size of the number. The reverse also works: `0` disables thinking for the session. That `0` carries the key's restrictions, so always-thinking models such as the Fable models, Opus 5.5, Sonnet 5.5 and Haiku 5.5 are unaffected, and adaptive-reasoning models on third-party providers may still think.